**Q: Do I have to open a Claude Code session every time I want to install a plugin? I'd like to do it from a setup script.**

No. Claude Code offers two places to run plugin commands. From your shell or a script, outside any session, you use `claude plugin <subcommand>`. These subcommands install and manage plugins without ever opening the `/plugin` panel, so they fit a setup script well. Inside a running Claude Code session, the commands are `/plugin` and `/reload-plugins`.

If you tend to type the plural, that works too: `claude plugins` is an alias for `claude plugin`. These two lines do the same thing:

```bash
claude plugin install formatter@my-marketplace
claude plugins install formatter@my-marketplace
```